`inputResponses` and `requestState` are the two additions an MCP client makes to `params` when it retries a request after elicitation in Model Context Protocol version 2026-07-28. Having received an `InputRequiredResult` (the server's request for user input) and gathered that input, the client resends the original request under a new JSON-RPC `id`. `inputResponses` carries the answers, and `requestState` echoes the server's exact value, if the server included one. Below is a retry of a call first sent with `id` 1, with `_meta` omitted:

```json
{
  "jsonrpc": "2.0",
  "id": 2,
  "method": "tools/call",
  "params": {
    "name": "bookVacation",
    "arguments": {
      "outboundFlight": "EX101",
      "returnFlight": "EX102",
      "hotelId": "beachfront-hotel"
    },
    "inputResponses": {
      "bookingConfirmation": {
        "action": "accept",
        "content": { "confirmBooking": true }
      }
    },
    "requestState": "opaque-string-from-the-server"
  }
}
```